**`clear_at` messages after clearing**

A `clear_at` system message (Claude API beta `mid-conversation-system-clear-at-2026-08-21`) is a one-turn reminder. After the next user message clears it, it renders nothing and costs no input tokens. It nevertheless remains in the record against which `thinking` blocks are checked on models with preserved thinking, such as Claude Fable 5.1 and Opus 5.5+. Each earlier copy therefore stays where it is, byte for byte. Deleting one frees no tokens and counts as an edit that invalidates the reasoning after it.